Adspirer Marketing Analytics & Attribution, a read-only plugin in the Claude marketplace, performs conversion-tracking audits. An audit verifies that Google Analytics (GA4), Google Tag Manager, the Meta Pixel and Conversions API, and the conversion actions of each platform are firing and configured correctly. The listing frames this as a check to run "before you make budget decisions on numbers that are wrong".